**Confirm the post, then write the record**

State changes wait for proof of delivery: bookmarks (last-read positions) move, ledger lines for reported items are added and `runs/<date>.md` is written only after Slack has confirmed the message. The proof is in the response body, which must show `"ok": true` and a `ts`. Ahead of all that comes a check for whether today's edition already exists. This ordering forms the last two run steps in `agent.md`, the instructions for Anthropic's Daily brief quickstart agent.